The Skills conformance scenarios for the Model Context Protocol (MCP) Skills extension were merged on September 11, 2026, through pull request 330 of the modelcontextprotocol/conformance repository. The Skills Over MCP Working Group lists the merge as a completed milestone. Its implementation success criterion calls for SDK and host implementations that pass the applicable conformance scenarios.